**Q: Before I connect Nansen to Claude: I need my own Nansen login, and the data calls use credits, correct?**

Correct on both points. The Nansen plugin for Claude requires signing in with a Nansen account. It has 16 tools, split into two groups with different terms. Thirteen are data tools, which are read-only and use Nansen API credits. The other three are feedback tools, which are free and cannot trade or move funds. The credit use therefore comes from the data tools, such as those that fetch token or wallet information, while the feedback tools cost nothing. These terms are stated on the plugin's Claude marketplace listing.